**Will a spend cap truncate a response being generated?**

It won't. A model request that was admitted while a Claude Managed Agents (beta) session was still under its cap runs to completion. What stops is the following request: all threads pause before issuing another once consumed list cost (spend at public list rates) has reached the limit. This check ahead of each request is how the session budget is enforced.